A product manager at a tour operator has heard plenty about AI agents for online shops, but her company sells nights and seats tied to dates. She wants a working demo that treats availability as a calendar matter before she briefs her engineers.

Anthropic's GitHub repository anthropics/commerce-agents has one in `examples/travel/`, called ACME Travel. ACME Travel is a made-up company, and its data comes from mock backends loading fixture files. The demo runs two agents, a shopping agent for travelers and a merchant agent for the supplier, over a single date-bound catalog of stays, flights and experiences. It is one of four vertical demos in the repository, alongside retail, telecom and entertainment. Because both agents share the same catalog, she can look at the buying side and the selling side of one travel business in a single example.